**Q: So I've submitted a pile of requests to the Claude API as a batch, and now I'm just sitting here wondering whether it's done. Can I keep asking without breaking anything?**

You can. Retrieve a Message Batch is idempotent, which means that repeating the call has the same effect as making it once, and it can be used to poll for Message Batch completion:

```
GET /v1/messages/batches/{message_batch_id}
```

Replace `{message_batch_id}` with the ID of your batch. Getting the output takes one more step: the response contains a `results_url` field, and you access the results of the Message Batch by making a request to the address in that field.